**Get Work Item: request headers**

Get Work Item, the beta Claude API endpoint `GET /v1/environments/{environment_id}/work/{work_id}` for reading one unit of work in a self-hosted environment, lists three headers, all marked optional:

- `anthropic-version`, a string
- `anthropic-beta`, an array of `AnthropicBeta` values
- `anthropic-workspace-id`, a string